**Q: I see some Claude Code plugin eval cases have a `case.yaml`. What is it for, and can I paste my `prompt.md` frontmatter straight into it?**

`case.yaml` describes a `claude plugin eval` case in YAML. It can replace `prompt.md` or sit beside it, and it adds fields that point at other files. A straight paste won't fit, because the layout differs. The file requires `schema_version: "1.1"` and `name`. The fields `description`, `tags`, `plugins`, `runs`, and `expected_outcome` stay at the top level. The fields `model`, `max_turns`, `timeout_seconds`, `allowed_tools`, `disallowed_tools`, `append_system_prompt`, and `env` move under `execution:`. Plugin evals need Claude Code v2.1.269 or later.

```yaml
schema_version: "1.1"
name: summarize-todos
tags: [smoke]
runs: 5
execution:
  max_turns: 30
  allowed_tools: [Read, Glob, Grep, Skill]
```